**Q: We're planning to offer Claude Opus 5.6 to a few clients who passed on Enterprise Frontier Safeguards. Our platform runs on Amazon Bedrock in two Regions. Anything we have to switch on first, or is a user profile enough?**

There is one account setting to change. To serve Claude Opus 5.6 or any Claude Fable model to end customers who don't use Enterprise Frontier Safeguards (EFS), your AWS account's retention mode must be `aws_review`. The mode is set per Region, so you set it in both of yours:

```bash
aws bedrock put-account-data-retention --mode aws_review --region us-east-1
```

Run it again with the second Region as the `--region` value. These clients need a user profile created without the attestation, and no Bedrock project. If their requests are retained, Amazon stores and reviews them.